**Q: Stage 1 of the Claude Security plugin's attack-surface-analysis pipeline already lists entry points. My understanding is that stage 2 still doesn't take that list on trust. Is that right?**

A: That's right. Stage 2, the Early Reachability Audit, treats the entry points in a stage-1 handoff as "leads, not inventory". The two stages work under different rules: stage 1 inventoried what the default configuration exposes, while stage 2 is configuration-independent and treats every configuration-gated branch as takeable. Two duties follow. Each inherited entry point, meaning a place where input comes into the program, is re-verified against the code. The list is then extended to entry points that exist only under some configuration, such as a listener that an option starts.